**Scrolling back past several compactions in Claude Code**

In a session that had been compacted repeatedly, Claude Code once let you scroll back through just the latest interval of earlier history. From August 7, 2026, with release 2.1.224, the whole history from before those repeated compactions stayed available in scrollback. Compaction here means the process that holds a long conversation within the context window. The display mode that gained this complete scrollback was fullscreen mode.